Tomás maintains a deploy script and wants it to kick off a saved Claude Code job in the cloud after every release. Searching the API reference for the name he sees in the interface, he keeps landing on a page about "routines" and suspects he has the wrong product.

He has the right one. The feature is a Claude Code cloud scheduled task (research preview) with an API trigger, which starts a run when an HTTP POST with a bearer token reaches the task's own endpoint. Scheduled tasks were previously called routines, and the API keeps that name in these places:

* the `/fire` endpoint path
* that endpoint's beta header
* its response `type`
* the `<routine-fire-payload>` tag
* the reference page titled "Trigger a routine through the API"

Tomás should expect the older word in requests and responses and follow that reference page.